Turning on dynamic workflows for an agent adds a family of events to the streams of its sessions in Claude Managed Agents, which is in beta. One event announces a new workflow run, three report status (running, idle, ended), one reports errors and two mark entering and leaving a phase. Their types are `workflow_run.created`, `workflow_run.status_running`, `workflow_run.status_idle`, `workflow_run.status_ended`, `workflow_run.error`, `workflow_run.phase_started` and `workflow_run.phase_ended`, together written `workflow_run.*`. The field common to every one is `workflow_run_id`, spelled `WorkflowRunID` in Go and C#, `workflowRunId` in Java and `workflowRunID` in PHP.